**I spotted `compact-2026-01-12` and `compact_20260112` in the same Claude TypeScript SDK call. One of them is a typo, right? Can I use a single constant?**

Both spellings are correct, so keep two values. They turn on compaction, the beta feature that summarizes earlier context server-side in long conversations. The hyphenated string is the beta flag and belongs in `betas`. The underscored string is the edit type and belongs in `context_management.edits`.

```typescript
const response = await client.beta.messages.create({
  betas: ["compact-2026-01-12"],
  model: "claude-opus-5-6",
  max_tokens: 16000,
  messages,
  context_management: {
    edits: [{ type: "compact_20260112" }],
  },
});
```

Note the `beta` namespace in the call. Compaction is available on Fable / Mythos 5/5.1/5.2, Opus 4.6+ and Sonnet 4.6+, and the returned `compaction` block must go back on later requests.